**Contacting Claude Support about an Entra ID email mismatch**

Claude Support handles these Microsoft Entra ID SSO/SCIM email mismatch cases for Enterprise plans and Console organizations using SCIM provisioning:

- SCIM and SSO attributes appear identical, but people still cannot access their seats.
- You need confirmation of the email Claude recorded during SCIM provisioning for specific people.
- Ghost accounts (wrong-email seats) or rogue free orgs need cleanup.
- People hit an out-of-seats error despite available contracted seats.

Include the organization's domain, the affected person's email, and screenshots of the attribute mapping.